**My agent is set to `always_ask`, so any session I start from it asks for approval, right? I do pass a custom tool list on some sessions.**

Not for those sessions. With Claude Managed Agents on Amazon Bedrock, which is in beta, a session that overrides the agent's tools replaces them. The override isn't layered on top of what the agent has, so the approval policy saved on the agent's toolsets doesn't carry into it.

Repeat the setup inside the override: put `{"type": "always_ask"}` in the toolset's `default_config.permission_policy`, and also on each per-tool `configs` entry that names a different policy. `always_ask` is the permission policy under which every call waits for your approval.